**Where is the reply once Claude stops asking for tools?**

A calendar agent on the Claude API has finished booking a standup, and the user expects a sentence confirming it. At that point the tool-running loop has ended, because `stop_reason` changed from `"tool_use"` to something else, and the `response` variable holds the last reply. Its content is a list of blocks, so Python code searches for the first one of type `"text"`. The match is stored as `final_text`, and the string itself is `final_text.text`.

```python
# after the while loop has exited
final_text = next(block for block in response.content if block.type == "text")
answer = final_text.text
```